**With several tools available, who decides which one gets called?**

*Just curious: if I pass two weather tools to the Claude API, do I have to say which to use and in what order?*

Claude picks, by matching the prompt against each tool's description. Suppose a request to `claude-sonnet-5` includes `get_weather`, described as "Get today's current weather for a city.", and `get_forecast`, described as "Get the weather forecast for the next few days for a city." The user asks, "I'm packing for a three-day trip to Denver. What's the weather today and over the next few days?" The model maps "today" to the first tool and "the next few days" to the second, and calls both. Sometimes the two calls arrive in the same turn and sometimes one after the other, so handle both cases.